The bare `Not found` 404 from the Claude Compliance API has two common meanings that look identical: the request carried no accepted credential, or the path does not exist. Status (404), type (`not_found_error`) and message all match in both cases. The body does not vary with the endpoint or with any resource ID. Even list endpoints, which look up no single resource, return it; `GET /v1/compliance/activities` is one example. Only the organization settings and Security posture endpoints use 401 for a missing or wrong-type key.